A contributor to anthropics/claude-cookbooks who wants a full quality check of one notebook can type `/notebook-review skills/my-notebook.ipynb` in Claude Code. To confirm that the Claude models in use are current, the command is `/model-check`. For validating links in markdown files and notebooks, it is `/link-review`, as in `/link-review README.md`. All three are slash commands shipped with the Claude Cookbooks repository, and they also run in its GitHub Actions CI.